"NOT cleared" is what a `clear-addin-cache` script from the claude-for-msft-365-install plugin prints when the add-in ID it was given matches nothing; the script also exits non-zero. This signals a typo or an add-in that was already removed, not success. The plugin's `debug` command says to re-run the script with no arguments, copy the ID from the list it prints, and not escalate to a folder-wide wipe because of the miss.

```bash
./scripts/clear-addin-cache.sh
```